**Keeping a managed plugin marketplace from auto-updating**

Administrators who wanted a managed plugin marketplace not to update automatically were given advance notice on November 23, 2026, with Claude Code 2.1.331. Auto-updating was to become the default in a later release, no earlier than November 30, 2026; 2.1.331 only announced it. The change concerned marketplaces in managed `extraKnownMarketplaces`, and adding `"autoUpdate": false` to one marketplace's entry excludes that marketplace.